**The `-p` flag for the MCP Inspector in Docker**

Docker's `-p` flag decides who can reach a containerized MCP Inspector (v2):

```
-p 127.0.0.1:6274:6274   # this machine only
-p 6274:6274             # every host interface
```

The bare form puts a process-spawning backend, plus the page that discloses its API token, on your whole local network. Keep the `127.0.0.1:` prefix on every published port. That means `6274`, and also `6275` and `6278` if you publish the MCP Apps listeners.